**Why an exception follows an error result in a Claude Agent SDK loop**

An exception that appears right after an error result message is expected behavior for a single-shot `query()` call in the Claude Agent SDK. The error result arrives in the message loop, and then the SDK raises. To catch it, put the loop inside try/except in Python, as below, or inside try/catch in TypeScript.

```python
import asyncio
from claude_agent_sdk import query, ClaudeAgentOptions, ResultMessage


async def main():
    options = ClaudeAgentOptions()
    try:
        async for message in query(
            prompt="Find and run the appropriate database query",
            options=options,
        ):
            if isinstance(message, ResultMessage) and message.subtype == "success":
                print(message.result)
    except Exception as error:
        print(f"Session ended with an error: {error}")


asyncio.run(main())
```